**Spot the bug: three Claude API caching setups that look fine**

Each setup uses Claude API prompt caching. A *marker* is a `cache_control` object on a content block, and *automatic caching* is the `cache_control` field at the top level of the request, available on models and platforms that support it. TTL means cache lifetime.

**Setup A.** An agent needs 1-hour caching, so a developer edits one line:

```json
"cache_control": {"type": "ephemeral", "ttl": "1h"},
"system": [
  {"type": "text", "text": "<static prefix>", "cache_control": {"type": "ephemeral"}}
]
```

*Bug:* the system marker still has its 5-minute default, because each mechanism defaults to 5 minutes separately. The 1-hour automatic entry now comes after a 5-minute one, and longer TTLs have to appear first. Add `"ttl": "1h"` to the marker too.

**Setup B.** A team wants reference material cached for 1 hour and the conversation for 5 minutes, using only the top-level field.

*Bug:* automatic caching creates exactly one breakpoint, so it cannot give two blocks different TTLs. Put an explicit 1-hour marker on the reference material and leave the tail at 5 minutes. That order, with the 1-hour entry ahead of the 5-minute entry, is allowed.

**Setup C.** An agent relies on automatic caching alone, and some of its turns append more than 20 positions.

*Bug:* the cache lookback spans 20 blocks, so after such a turn it can miss the previous entry. Explicit breakpoints are the right tool here. Count positions carefully before concluding that this applies: consecutive `tool_use` blocks count as one position, and a run of `tool_result` blocks also counts as one. A run of 25 `tool_use` blocks followed by a run of 25 `tool_result` blocks is two positions.